Before following any repair steps, a developer at a construction-estimating firm wants to be sure that they apply. The link between Claude and the cost database was set up long ago by someone who has since left.

Claude Enterprise lists MCP tunnels at **Organization settings > Tunnels** in claude.ai (https://claude.ai/admin-settings/tunnels). An Owner or Primary Owner opens a tunnel's page from there, so the developer may need to ask one.

Three signs mark a research preview tunnel: a **Beta** badge, a **Beta token**, or no **Connect tokens** section on the page. For such a tunnel, the troubleshooting instructions apply only on release 3.0.0 or later. On an earlier release, follow the upgrade from research preview or contact the Anthropic account team.